**Loading a local plugin for a single Claude Code session**

A plugin that sits on disk, whether as a directory or as a `.zip` archive, can be used in one Claude Code session without carrying over to later ones. The same goes for a folder of plugins, from which several are loaded together. Pass the path with `--plugin-dir`, and write the flag again for every additional path:

```bash
claude --plugin-dir A --plugin-dir B.zip
```